An executive assistant at an advisory firm uploads a blank pitch template and an Excel workbook for Claude to combine. She forgets to attach the company's brand mark and wonders afterward what will happen to the spot on each slide where it belongs.

The pitch-deck skill in Anthropic's anthropics/financial-services repository, which populates investment banking PowerPoint templates, tells Claude to use the logo file provided in the task materials. When no logo has been provided, the instruction is to flag the gap to the user with this exact text:

```
[LOGO NOT PROVIDED - please supply company logo]
```

The message tells her what is missing and what to send. The skill lists "Missing logo" among its common failures with the same remedy: use the logo from the task files, and flag it to the user if it is absent. Its pre-delivery checklist also includes "Logo present and correctly positioned."